**Waiting for the end without a home-made promise**

Each night a script written by Joaquín summarizes warehouse shift reports. To wait for a streamed reply to finish, he wrapped event listeners in a promise of his own.

Three promises on `MessageStream` in the Anthropic TypeScript SDK replace that wrapper. `await .finalMessage()` resolves with the last message received from the API and throws if no such message exists. `await .finalText()` resolves with the text of that last message. `await .done()` is an empty promise that resolves when the stream is done, which suits code that only needs to wait. Joaquín needs just the summary's words, so he picks `.finalText()`.

```ts
import Anthropic from '@anthropic-ai/sdk';

const anthropic = new Anthropic();

const stream = anthropic.messages.stream({
  model: 'claude-sonnet-5-6',
  max_tokens: 1024,
  messages: [{ role: 'user', content: 'Summarize: 40 pallets in, 38 out.' }],
});

const summary = await stream.finalText();
console.log(summary);
```